**Walking through every managed agent**

Collecting all agents from the Managed Agents beta on the Claude API takes a loop over `GET /v1/agents`, the List Agents endpoint. The first request goes out without a cursor. After each response, the client checks `next_page`: a null value means the list is complete, and any other value is copied unchanged into the next request. The cursor is opaque rather than a page number, and the query parameter that receives it is `page`.

```http
GET /v1/agents
GET /v1/agents?page=<next_page value from the previous response>
```